**Reusing instructions and a policy across customer questions (Python)**

A support app wants its fixed instructions and returns policy stored once and reused, while each customer asks something different. With the Claude Python SDK, the fixed parts become text blocks in a list, the final one is marked, and the varying question stays outside the cached part:

```python
system = [
    {"type": "text", "text": "You answer questions about returns."},
    {"type": "text", "text": POLICY,  # the full returns policy
     "cache_control": {"type": "ephemeral"}},
]
response = client.messages.create(
    model="claude-opus-5-5",
    max_tokens=4096,
    system=system,
    messages=[
        {"role": "user", "content": "Can I return opened headphones?"}
    ],
)
```

This is prompt caching of a system prompt, with `cache_control` as the marker for where caching stops.